**My Claude API stream stopped with an `overloaded_error` event in it. I only handle HTTP status codes. What is this?**

It is the streaming counterpart of an HTTP 529. During periods of high usage, a streaming Claude API response may send an `overloaded_error` event. In a non-streaming context, the same condition corresponds to HTTP error code 529. The evaluation data in the Claude Cookbook's retrieval augmented generation guide, published July 2, 2024, described this pairing.

If your error handling checks only for status 529, it covers the non-streaming form of the overload. Code that consumes a stream should also look for the `overloaded_error` event among the events it receives and recognize it as the same high-usage condition.